An IT director notices that several marketers have been using an AI assistant on their own and wonders whether that informal use should count when deciding on an official rollout. Zapier's experience, recorded in Anthropic's Claude Enterprise case study, started this way. Adoption of Claude at Zapier was grassroots: before any company-wide rollout, dozens of employees were already using Claude for personal productivity, and the Marketing team in particular led the way. Reid Robinson, Zapier's Lead Product Manager of AI, said "Many teams were very vocal about wanting access," and that those teams were very happy to finally get access to Claude.